Identity & Access set to "Can manage" carries a specific risk in a Claude Enterprise custom role. A role with this admin permission can create and edit groups and roles, and that includes its own role definition. It can also turn on Owner access (beta), the permission that gives a custom role all the admin permissions of an Owner. Members whose role is "Custom" and who hold it can therefore expand their own access. Reserve it for trusted security and IT administrators.